**What will I have running once I finish the single-machine setup of self-hosted Claude Managed Agents? I'd like the big picture before I type anything.**

You end up with three kinds of pieces on one machine, all started by Docker Compose: the server, a PostgreSQL database that belongs to it, and a set of workers. The workers give every session a sandbox container of its own.

With the stack running, you chat with an agent from your terminal and then verify that the agent's tool calls executed in a sandbox container. After that, you have the option of opening the same session in the console on your server. Treat all of this as a development environment: the Compose stack serves plain HTTP and is not for production.